**I was going to give the gateway's role just `bedrock:InvokeModel`. Enough for Claude apps gateway on AWS? And how does the role get attached on EKS versus ECS?**

That covers only one of three actions. The IAM role in the AWS example deployment of Claude apps gateway, with Amazon Bedrock as the upstream, carries all of these:

```json
"Action": ["bedrock:InvokeModel", "bedrock:InvokeModelWithResponseStream", "bedrock:CountTokens"]
```

Attachment depends on your compute. On Amazon ECS with Fargate, the role becomes the ECS task role. On Amazon EKS, you bind it through IAM Roles for Service Accounts (IRSA). These permissions are specific to Bedrock; if you use Claude Platform on AWS as the upstream, its IAM permissions are different.